**The `multiagent` argument for dynamic workflows (Python SDK)**

`multiagent` is the argument of `client.beta.agents.create` that gives a Claude Managed Agents agent (beta) dynamic workflows, meaning programs it writes to run many agents in the background:

```python
agent = client.beta.agents.create(
    name="Source Checker",
    model="claude-opus-5-6",
    tools=[{"type": "agent_toolset_20260401"}],
    multiagent={"type": "multiagent_20261001", "workflows": {"type": "enabled"}},
)
```

Because `subagents` is enabled by default with this type, the agent above can delegate to subagents too. Adding `"subagents": {"type": "disabled"}` to the block limits it to dynamic workflows. Amazon Bedrock doesn't support the `multiagent_20261001` type.